**Q: Users attach screenshots and documents to their Claude requests. I enabled Full content tracing, so why can't I open those attachments from the span?**

That's expected behavior. Full content (`content` in the Anthropic SDK) is the Claude API OpenTelemetry mode that adds model prompts and responses to spans, but images and documents appear only as their type. The span tells you that a message held an image or a document, and it doesn't carry the picture or the file itself. You can still read the text of the prompt and the response, up to the span content limit of 0.75 MB by default.